Debugging a trivia-question generator, a Java developer suspects that a helper class attaches extra headers and fields to each Claude request, ones the API doesn't document. He has started keeping a separate map of everything added so that he can log it later.

That side map is unnecessary. In the Anthropic Java SDK, the built params object exposes the undocumented parameters that were added on its builder:

```java
MessageCreateParams params = MessageCreateParams.builder()
    .maxTokens(1024L)
    .addUserMessage("Write a geography question")
    .model(Model.CLAUDE_OPUS_5_6)
    .putAdditionalHeader("Secret-Header", "42")
    .putAdditionalQueryParam("secret_query_param", "42")
    .putAdditionalBodyProperty("secretProperty", JsonValue.from("42"))
    .build();

System.out.println(params._additionalHeaders());
System.out.println(params._additionalQueryParams());
System.out.println(params._additionalBodyProperties());
```

Each accessor starts with an underscore and covers one location: `_additionalHeaders()` for headers, `_additionalQueryParams()` for query parameters, and `_additionalBodyProperties()` for the body. The `putAdditional` methods that set these values should receive trusted input only, since they can replace values the client sets.